**Applying least privilege to an agent**

By default, an agent in a Claude Code plugin can use every tool, because nothing restricts it when its frontmatter names none. Anthropic's agent-development skill in the plugin-dev toolkit treats the principle of least privilege as best practice, meaning the agent is given only the minimum set it needs. The restriction is written as an array of tool names, such as `["Read", "Write", "Grep", "Bash"]`, assigned to the optional field `tools`.